**To delete a phone number in Zoom Number Management, do I send DELETE to the path with the number's ID?**

No. In the Zoom plugin's Number Management reference (`anthropics/knowledge-work-plugins`), the path with `{phoneNumberId}` has only two methods: GET retrieves one number (`getPhoneNumber`) and PATCH updates it (`updatePhoneNumberDetail`). Deletion happens on the collection path, `/number_management/numbers`, where DELETE deletes phone numbers (`DeleteNumbers`) and GET lists them (`listPhoneNumbers`). The four operations look like this:

```
GET    /number_management/numbers
DELETE /number_management/numbers
GET    /number_management/numbers/{phoneNumberId}
PATCH  /number_management/numbers/{phoneNumberId}
```

All four belong to the Phone Numbers tag and use the base URL `https://api.zoom.us/v2`.